`mcp-tunnel-setup` is the ServiceAccount under which the setup component of the MCP tunnel Helm chart (Claude Platform, research preview) runs when both release and namespace are named `mcp-tunnel`. Register the cluster's OIDC issuer for Workload Identity Federation, then create a rule with these fields:

| Field | Value |
| --- | --- |
| Subject | `system:serviceaccount:mcp-tunnel:mcp-tunnel-setup` |
| Audience | `api.anthropic.com` |
| Scope | `workspace:manage_tunnels` |

The name follows Helm's `fullname` convention, so confirm it before creating the rule for any other release name:

```bash
helm template <release> ... | grep -A2 'kind: ServiceAccount'
```